**Our Claude setup is the Anthropic-managed one on Google Cloud. How would I pull the list of telemetry destinations there, and what do I authenticate with?**

On Google Cloud (Anthropic managed), you authenticate with a gcloud access token and call the beta List Telemetry Destinations endpoint through `claude.googleapis.com`:

```bash
curl https://claude.googleapis.com/v1/projects/$ANTHROPIC_GOOGLE_CLOUD_PROJECT/locations/global/claudeOrganization/invoke/v1/organizations/telemetry_destinations \
    -H 'anthropic-version: 2026-10-21' \
    -H "Authorization: Bearer $(gcloud auth application-default print-access-token)"
```

The bearer token comes from `gcloud auth application-default print-access-token`, which the shell runs inline. Set `ANTHROPIC_GOOGLE_CLOUD_PROJECT` to your project first. In the URL, the standard path `/v1/organizations/telemetry_destinations` follows the prefix that ends in `locations/global/claudeOrganization/invoke`.